Writing a full test suite takes an automated QA agent longer than its owners would like. The agent is being built in Managed Agents, and the team, still choosing a model, leans toward Claude Fable 5.2.

Fast mode, which gives up to 2.5x higher output tokens per second at premium pricing, changes that choice. In Managed Agents it is listed only for Opus models:

- **Claude API:** Claude Opus 5.5 (available) and Claude Opus 5 (research preview; contact the account manager for access).
- **Claude Models on Google Cloud (Anthropic managed):** Claude Opus 5.6 and Claude Opus 5.5, both available.

Claude Fable 5.2 and Claude Mythos 5.2 have fast mode listings only for the Messages API. After picking an Opus model offered on its platform, the team puts `speed: "fast"` on the agent's model object, which is where Managed Agents takes the setting.